**Where Claude artifacts are available**

Claude artifacts run in Claude on web and desktop, in Claude Code, and at claude.ai/design for standalone Claude Design until it closes. Claude for iOS and Claude for Android let users ask for an artifact, view the result, and edit docs, decks, designs, and sheets. Third-party cloud platforms don't offer artifacts.